**Update Workspace: HTTP 400 codes that name storage**

Update Workspace, the Claude API's beta endpoint at `POST /v1/organizations/workspaces/{workspace_id}`, has ten HTTP 400 error codes with storage in their names. They are `external_storage_not_available`, `human_review_on_with_external_storage`, `invalid_storage_arn`, `storage_attach_limit_reached`, `storage_capacity_reached`, `storage_not_attachable`, `storage_profile_mismatch`, `storage_profile_still_required`, `storage_verification_failed` and `transcripts_storage_required`. Each is delivered in the response body as the value of `error.details.error_code`.